# Decision guide: overriding a Claude Code setting just for yourself

Your team's `.claude/settings.json` sets a value that you want to change without affecting anyone else. The right tool in Claude Code depends on how long the change should last and which key is involved.

**You want the change in every session of this one project.** Put the key in `.claude/settings.local.json`, the project local settings file. For instance, this entry hides the tips shown under the spinner:

```json
{
  "spinnerTipsEnabled": false
}
```

Project local settings take precedence over shared project settings. The override applies to your sessions in that project, and your teammates notice no difference.

**You want the change for one session.** Pass JSON on the command line:

```bash
claude --settings '{"spinnerTipsEnabled": true}'
```

The command line level outranks every settings file except managed settings, which are the ones your organization deploys. The flag writes nothing to disk, so your next session returns to what the files say.

**The key has its own flag or environment variable.** Some keys can be overridden this way whichever file set them. For the `model` setting, `ANTHROPIC_MODEL` wins over the files, and `--model` wins over both the variable and the files for a session.

**You want to undo an override.** A `--settings` value disappears when the session ends. For a key-specific override, drop the flag or unset the variable. These pairings are decided key by key, so what holds for `model` should not be assumed for other keys.